**Design note: choosing a Rust client for an agent-backed build service**

*Context.* A team is writing a build-assistant service in Rust with the `anthropic` crate. The service will rely on Managed Agents, a beta part of Claude Platform built around agents (persistent definitions with a name, model, system prompt and tools) and environments created for them. The team may later route traffic through a cloud provider, so the choice of client matters now.

*Client.* Cloud support is not uniform. Of the Rust SDK's cloud platform clients, just two carry the Managed Agents methods: `platforms::aws` and `platforms::google_cloud`. Any other cloud platform client is ruled out for this service.

*Call surface.* All Managed Agents calls go through `client.beta()`, as in `client.beta().agents()` or `client.beta().environments()`. The service sets no beta header of its own, since these methods attach it themselves.

*Imports.* Each resource keeps its types in a module with the matching name. Agent types come from `anthropic::types::beta::agents`, environment types from `anthropic::types::beta::environments`, and the types for `client.beta().vaults()` from `anthropic::types::beta::vaults`. When an engineer needs a binding they have not used before, they look it up in the crate's `api.md` and source code instead of guessing a name.

*Provisioning.* The team follows the recommended route: agents and environments are defined as files under version control and synced with the `ant apply` CLI command. The service itself only reads their IDs. Should a future case force creation from Rust code, that code belongs in a setup step, and the IDs it gets back must be stored.